**Q: The GEO study I'm looking at seems to mix paired-end and single-end samples. How do I see the breakdown, and what do I type to grab only one kind?**

Use the `groups` subcommand of `sra_geo_fetch.py`, from the nextflow-development skill in Anthropic's bio-research plugin:

```bash
python scripts/sra_geo_fetch.py groups <GEO_ID>
```

It organizes the study's samples by data type and layout, giving each group's count, GSM range and estimated size, which is useful for studies with mixed data types. It also prints the group names accepted by the `--subset` option, formed from data type and layout. The example output lists "RNA-Seq:PAIRED" with 42 samples (~87.4 GB) and "RNA-Seq:SINGLE" with 7 samples (~4.5 GB).